Two choices carry into the deployment of a replacement install on an MCP tunnel in Claude Enterprise: the new certificate option, and any replica count picked so that all installs total at most three pods and hosts. The tunnel already exists, so the replacement joins it as another install. It still needs the full procedure, beginning to end, which is either the Helm setup or the Docker Compose setup.